**Keeping stdout clean when Claude Code reports an unknown model ID**

A program that parses the stdout of a `-p` run never needs to strip out Claude Code's notice about an unrecognized model ID, whichever `--output-format` it chose, because non-interactive mode sends that notice to stderr. Interactive and background sessions handle it differently and place it in the debug log, which `--debug` saves to `~/.claude/debug/<session-id>.txt`. In either location, the notice is the line beginning `[claude-code:unrecognized_model]`.